`The term '/plugin' is not recognized as the name of a cmdlet` is the PowerShell error you get for typing `/plugin ...` at a PowerShell prompt. The reason is that `/plugin` is a Claude Code command and not a program. One fix is to run `claude` and then type `/plugin` at the Claude Code prompt. The other installs from PowerShell with no session:

```shell
claude plugin install <plugin>@<marketplace>
```